**Protecting the link between a maker device and the Claude desktop app**

Transcript snippets and tool-call hints travel over the Bluetooth LE connection to a Hardware Buddy device, so makers are advised to encrypt it. The recommended setup is to advertise DisplayOnly IO capability and to set encrypted-only access on the characteristics of the Nordic UART Service (NUS, the serial-over-BLE transport the protocol uses) and on the TX CCCD. Together these settings are how a device requires LE Secure Connections bonding, as the Hardware Buddy BLE protocol reference recommends.